**I use two calendar apps, and events that Claude drafts on my Android phone aren't opening properly. Any idea what's wrong?**

With two calendar apps, the default setting is a sensible place to look. When events from Claude for Android don't open correctly, check that the calendar you prefer is the one set as default for calendar events. Two other checks apply as well: verify that a calendar app is actually installed on the device, and make sure the one you're trying to use has its latest update. If the trouble is with changing an existing event, keep in mind that Claude's ability to edit an event depends on your ownership of it.